**Notability Learn launched with everything at once, live Smart Notes included, right?**

No. Notability shipped the first version of Notability Learn, its Claude-powered study layer, in two months, in time to anchor the company's back-to-school release in 2024. Live Smart Notes (real-time summaries of audio recordings), new quiz types, summaries and takeaways came later, in updates timed to new Claude releases. Marc Provost, Notability's Chief Product Officer, said the integration went smoothly in part because "we used Claude itself to improve our prompts and fix issues." Those later updates also brought steady gains in the quality of the study materials.